`connect()` and `postMessage()` are the Zoom Apps SDK methods for communication between app instances. `connect()` connects to other instances of the app, and `postMessage()` sends a message to the instances that are connected. The zoom-apps-sdk skill in the partner-built Zoom plugin lists both among the common APIs of `@zoom/appssdk` and links an App Communication example, `examples/app-communication.md`, described as "connect + postMessage between instances".